The Crossbeam MCP Server has three uses named in Crossbeam's Claude marketplace listing. It can enrich AI responses with real-time ecosystem context, it can power what the listing calls "smarter prioritization," and it can uncover co-sell opportunities. The listing says this happens without leaving the conversation in Claude.